A script that repeats its request to archive a registered OIDC identity provider (a federation issuer) in the Claude API will not see the archive timestamp move forward. The repeated call hands back the same issuer with the `archived_at` it received originally. This is the idempotent behavior of the Archive Federation Issuer endpoint, reached at `POST /v1/organizations/federation_issuers/{federation_issuer_id}/archive`.